# Handover memo for administrators of SSH hosts: Claude Desktop v5.11492

**Versions to record**

| Claude Desktop | Date | Bundled Claude Code |
|---|---|---|
| v5.11492.0 | 2026-11-12 | 2.1.321 |
| v5.11492.2 | 2026-11-13 | 2.1.321 |
| v5.11492.5 | 2026-11-13 | 2.1.325 |

Both v5.11492.2 and v5.11492.5 listed the same SSH helper version, 87375cc7c944eb9d45c8d9267edc70a4b4827961, although their Claude Code versions differ.

**MCP servers run on the host.** Version 5.11492.0 changed SSH sessions that use the app's built-in SSH library, which includes setups with `sshTransport` (beta) set to `builtin`. On Mac and Linux hosts, the MCP servers defined in `claude_desktop_config.json` run under Claude Code on the host, matching what happens over OpenSSH. The host's MCP rules govern them, and they end when the session does.

**Connector prompts reach SSH sessions.** From that release, Code tab sessions over SSH, along with local and WSL ones, ask before calling a connector tool that the organization has limited to "Needs approval" in claude.ai. This holds in all permission modes but not in scheduled runs. Users outside Auto and plan mode can be offered "Allow for this session". The change left third-party deployments out.

**Which `cleanupPeriodDays` the app follows.** Also in v5.11492.0, and again not for third-party deployments, a value set on the computer through Claude Code's managed settings began to count. Server-managed settings must set none, and the person's own value (default 30 days) must not be shorter.